**Q: We're thinking of parking a workspace on Legacy ZDR for a while and then bringing EFS back. We use Claude Models on Google Cloud (Anthropic managed). What does the return trip look like?**

A: It goes through a new workspace. Selecting the **Legacy ZDR** (Zero Data Retention) card on a workspace's **Data retention** page in the Claude Console takes that workspace off Enterprise Frontier Safeguards (EFS, in beta). On Claude Models on Google Cloud (Anthropic managed), the way to use EFS again after **Legacy ZDR** is to create a new workspace on the **Enterprise Frontier Safeguards** card.

Factor that in before you save the change. Also respond to the workspace's open Safety Cases and wait until they close, since changing or removing its customer-owned bucket first means Anthropic might not read your response file.